**An approved local server gets refused**

Sofia's administrator approved a local tool server for the team, yet adding it from her terminal fails with a refusal.

In Claude Code managed from the Enterprise Admin Console, `claude mcp` commands such as `claude mcp list` can use an out-of-date stored copy of the organization's settings. On a computer whose managed settings name the organization, these commands can ignore the `allowedMcpServers` list in the console's JSON. While **Allow local MCP servers** is off, `claude mcp add` can then refuse a local MCP server that's on the list.

The administrator can set `enforceAnthropicSignIn` in the computer's managed settings, which makes `claude mcp` commands download the settings first. It shouldn't be set on a computer that also runs Claude Desktop on the organization's provider, so the administrator checks Sofia's machine for that before making the change.